**Where is Settings in the Claude app for iOS?**

*Hi! I'm brand new and trying to upgrade to Claude Pro on my iPhone. Someone said to tap the gear, but I've looked around and can't see a gear anywhere. What am I missing?*

The control is in the side menu, and it doesn't always look like a gear. In the Claude app for iOS, open the side menu first and then look at the bottom left. You will see a gear icon, your initials, or your photo there. Whichever one appears, tapping it opens Settings. For the Claude Pro upgrade, continue from Settings by tapping "Upgrade" on the "Get more Claude" card.